Your platform doesn't gain an approval because one of its customers has one. If Anthropic approves a customer for one of its programs, the approval is that customer's own. For the customer to use the program through your platform, you are required to have a user profile for them, meaning the Claude Platform record that attributes Claude API requests to a single end customer. One program that works this way is the Cyber Verification Program.